**Is the testing checklist in `/plugin-dev:create-plugin` something Claude ticks off by itself, with every item mandatory?**

No on both points. In Anthropic's plugin-dev workflow for building Claude Code plugins, the Phase 7 verification checklist is for the user to perform. Three items carry no condition: skills load when triggered (you ask questions with their trigger phrases), user-invoked skills appear in `/help` and execute correctly, and agents trigger on appropriate scenarios. The other three are marked "if applicable": hooks activate on events, MCP (Model Context Protocol) servers connect, and settings files work. A plugin with no hooks, MCP server or settings has nothing to check for those three items.